A freelancer is making a class-review page for a yoga studio. It must always show the details of a Zoom session, and it should add the recording when the instructor's account has allowed that.

A matching example, `meetingWithOptionalRecording`, appears in the authorization-patterns reference of the partner-built Zoom plugin for Claude (`anthropics/knowledge-work-plugins`). It is a chain for `executeWithDegradation`, a backend function that skips optional steps when scopes (OAuth permissions) are missing.

```javascript
const meetingWithOptionalRecording = [
  {
    name: 'getMeeting',
    required: true,
    requiredScopes: ['meeting:read'],
    execute: async (token) => getMeetingDetails(meetingId, token)
  },
  {
    name: 'getRecordings',
    required: false,
    requiredScopes: ['recording:read'],
    execute: async (token, prev) => {
      const meeting = prev.find(r => r.name === 'getMeeting').data;
      return getRecordings(meeting.uuid, token);
    }
  }
];
```

`getMeeting` is required and needs `meeting:read`. `getRecordings` is optional and needs `recording:read`; it finds the `getMeeting` result among the previous results and passes on the meeting's `uuid`. A token without `recording:read` loses only that step.